A developer whose Claude API responses vary too much has several prompt-level remedies. Defining the exact output format is one. Writing the opening of the `Assistant` turn (called prefilling, and unavailable on Claude Mythos Preview and on Claude 4.6 and later models) is another. Showing examples of the wanted output and grounding answers in retrieval complete the set. These four are the techniques that Anthropic collects in its Claude Platform guidance titled "Increase output consistency."